**skill-creator's writing-style advice**

The skill-creator skill in anthropics/claude-plugins-official gives short advice on the style of a skill's instructions. It asks the author to try explaining to the model why things are important "in lieu of heavy-handed musty MUSTs". It also asks for theory of mind, and for a skill that is general and not narrowly fitted to specific examples. The process it recommends has two stages: write a draft first, then look at it with fresh eyes and improve it.